Switching Amazon Bedrock endpoints for Claude Sonnet 5.6 is conditional, and two checks come first. One is whether the switch is needed, which is the case if you call `bedrock-mantle` and Claude Sonnet 5.6 isn't among its supported models. The other is whether the features you depend on, token counting for instance, are supported, and that check belongs before the change of endpoint. The endpoint to call in that situation is `bedrock-runtime`.